On the Claude API, `usage` reports token counts for tool use prompts exactly as it does for other requests. Tool use, also called function calling, lets Claude call functions defined by the developer or provided by Anthropic. When a prompt of that kind is sent, the response includes two figures in its `usage` metrics: the input token count and the output token count. These are the two token quantities on which tool use pricing is based, and the input total covers the tokens in the `tools` parameter.